Long ago, Oleg added a rule permitting the merge tool by name to his company's Claude Desktop configuration. Engineers kept seeing a prompt anyway, and he forgot about it. Now a fleet update is scheduled.

The forgotten rule matters. For the local GitHub connector built into Claude Desktop on third-party inference, version 19.28495.1 or later honors an `allow` in `toolPolicy` that exactly names one of the seven irreversible tools: `merge_pull_request`, `push_files`, `create_or_update_file`, `delete_file`, `actions_run_trigger`, `pull_request_review_write`, or `delete_repository`. It follows the same rules as the Microsoft 365 send tools. An exact-name `allow` set earlier takes effect when a device updates. If Oleg wants Claude to ask before every merge, he should change `merge_pull_request` to `ask` before the devices update.